Leila, an account executive, wants Claude Cowork to brief her each morning. She looks for the Productivity plugin, which ships with the /start and /update skills, and finds that she can't add it. Her company's admin manages plugins and hasn't made this one available yet, so she assumes she has to wait.

She can skip the plugin, because the morning briefing prompt works without it. Leila adds a connector for each tool she wants Claude to use, points Claude Cowork at a Daily folder, and pastes the briefing prompt, which begins:

```
Run my morning briefing. Tell me what's on fire, what's due, who's waiting on me, and the three things I should do first. Keep it under a page.
```